**`!mute` at a channel's top level (Claude Tag)**

`!mute` doesn't mute a whole channel, because Claude Tag has no channel-level mute. Sent at a channel's top level, the command only makes Claude post this hint:

```text
:mute: Muting works per thread — reply `@Claude !mute` (or `!unmute`) inside the thread you mean.
```

To quiet unprompted replies across an entire channel, set the channel's **How Claude participates** setting to **Only when @-mentioned**.